The Kpler MCP connector, a plugin in the Claude marketplace, opens seven areas of Kpler's maritime and commodities intelligence to Claude, according to its listing. These are analyst-verified trade flows, AIS vessel tracking, port calls, refinery operations, freight markets, compliance risk, and supply/demand balances. Claude's access to all of these areas is read-only.